Inside a homework-help app, the backend spawns a shell process for every student question, runs a command-line call to the Claude API, and parses whatever text comes back. Reacting to tool calls in the middle of a task has become awkward through that subprocess.

Per-question work is the data plane, and it belongs in application code through an Anthropic SDK. Sessions and events are dynamic resources that come up on every task or every turn. The pattern is to create a session per task, stream its events, and react to tool calls as part of the product's own logic. The typical SDK calls are `sessions.create()` when a student submits a question, `events.stream()` to follow what happens, and `events.send()` to send events. The Anthropic CLI, `ant`, reaches the same API, but it is better used for relatively static resources such as the app's agents and environments.